On a Monday, a brand designer opens her company's design system in Claude and finds the old button colors. She remembers adjusting them on claude.ai/design, but a colleague had already moved the design system over before she made those tweaks.

This is how the move from standalone Claude Design works. When a design system moves to Claude, the original stays in the standalone version. Design systems that have already moved are read-only there for everyone, and changes made in the standalone version after the move did not carry over.

She needs to make those changes again in Claude, on the moved design system. Including it in a later move won't help, because a later move doesn't update a design system that has already moved. The standalone site closes on December 14, 2026.